Setting `strict: true` on tool definitions turns on strict tool use in the Claude API, and combining it with the `tool_choice` type `any` yields two guarantees: Claude calls one of the tools, and the inputs match that tool's schema. In Python the forcing half is `tool_choice={"type": "any"}`. The combination needs a model that accepts forced tool use, such as Claude Opus 5. Claude Fable 5.2 and 5.1, Mythos 5.2 and 5.1, Opus 5.6 and 5.5, and Sonnet 5.6 and 5.5 return a 400 error for `any`.